Imagine a review that rejects a draft, so the draft goes back for revision, and this continues until the review passes or a set number of rounds runs out. That loop needs code that reads an agent's result and decides what follows. In Claude Managed Agents (beta), the workflow program does this: within a phase, a named stage of the run, it can repeat work and choose its next step.